**Baseline repeat: measuring noise on the eval**

A baseline repeat means running the unchanged Claude API setup twice on the eval, the project's quality test. The gap between those two runs is the noise of the latency comparison. A changed setup is then read against that gap. If its difference from the current setup falls inside the gap, the finding is "can't tell". That finding differs from "no change": it says only that this measurement could not separate an effect from ordinary variation.